**Questions and answers on the components of Cue — Beyond Slides**

*What does the plugin include?*
Cue — Beyond Slides, a plugin in the Claude marketplace, comes with two components. Their names are Cue and cue-decks.

*What does the Cue component connect to?*
It connects to cue.humanmeetsai.com.

*What is cue-decks for?*
The plugin's listing says that cue-decks creates and revises four kinds of output in cue: animated presentations, pitch decks, workshop slides and print-ready documents.

*Does cue-decks only make new material?*
No. Its description names both creating and revising, so it covers the first version of a pitch deck and later changes to it.

*When is cue-decks meant to be used?*
Among its listed uses are a requested cue draft, meaning a case where a draft in cue has been asked for, and a presentation built from notes with a private preview.

*How does a presentation get from preview to audience?*
The listing gives the order. A user opens a private preview, makes revisions in Claude, and then presents the result with cue.

*How do the two components differ?*
Cue is described by what it connects to, the address cue.humanmeetsai.com. The cue-decks component is described by what it does, which is producing and changing presentations and print-ready documents in cue.